A second-year associate defending a product claim saw two ways to argue causation. One attacked the plaintiff's expert, and the other accepted the expert but pointed to an intervening event. He hoped the drafting tool would pick the better route so he could hand the partner one clean section.

The brief-section-drafter skill in the litigation-legal plugin of Anthropic's claude-for-legal repository does not make that choice. Deciding strategy is on its list of things it does not do. When an issue can be argued in two ways, Claude is told to flag both and let the partner choose. The associate should therefore expect a draft that sets out both causation approaches, and he brings the two options to the partner, who decides which one the brief will pursue.